# Prompt review: notes on three Claude Code requests

A team lead reviewed three prompts that a new engineer had drafted for Claude Code and left comments on each.

**Draft 1**

```text
Open userService.ts, find the validate function, add a null check on line 42.
```

*Comment:* You have given Claude a recipe and left out the reason. State what you want and why, and let it determine where to edit, since it can explore the code itself. Try: "Users with no email are crashing the validation step. Make it handle that gracefully and add a test." Knowing the file is still useful. Claude can search without help, but naming a file you are already sure of saves time and tokens, so keep the pointer and drop the line-by-line orders.

**Draft 2**

```text
Add a handler for the new endpoint.
```

*Comment:* Nothing here says when the job is finished. Add acceptance criteria now, because that is more efficient than several rounds of revision later. Suitable ones are "tests pass," "matches the style of the other handlers" and "no new dependencies."

**Draft 3**

```text
Add rate limiting to the public API.
```

*Comment:* This will reach many files, so begin in plan mode, the Claude Code mode for scoping a big task before making edits. Send this first:

```text
Plan how you'd add rate limiting to the public API. Don't change anything yet.
```

Go through the plan that comes back and revise it by talking with Claude. When you agree with it, switch modes and say "do step 1."